A logistics dashboard detours one turn to Claude Opus 4.7, which rejects `role: "system"` messages, so the router omits them and folds their instructions into the top-level system prompt. It then reuses that altered request when returning to the main model, one with preserved thinking that accepts system messages, and gets a 400 error.

The cause is the prefix check: on models with preserved thinking, a thinking block is tied to `system`, `tools`, and every earlier message, and it fails the check if any of them changes. On returning to a model that accepts system messages, send the full stored history with the original system prompt and tools.

The detour itself is fine. On the Claude API, such temporary changes are safe on models without preserved thinking, because the prefix check skips those models and their blocks.